**Sprinkling cache markers everywhere**

*New to the Claude API. To cache, do I put `cache_control` on whatever looks big?*

Size is the wrong guide, and improvised markers are best avoided. Work out the prompt's design first, then place `cache_control` markers to match it. The ordering principle is static content first, followed by whatever varies from call to call. For example, fixed instructions come ahead of today's date or the user's question. One warning applies if you have to rearrange things to get there: moving content changes the prompt the model sees. Run your eval, the test set that scores output quality, on the reordered version before shipping it.